A portfolio manager complains that the background pages in a draft report are long stretches of unbroken text, with the graphics bunched at the end. The associate who has to fix it wants a rule for spacing them.

One is given in the initiating-coverage skill, which belongs to the equity-research plugin in Anthropic's financial-services repository. Its chart integration strategy for Task 5 (Report Assembly) inserts one chart for every 200-300 words of text. Each chart goes immediately after the paragraph that discusses its topic. The Company 101 section, the company background on pages 6-17, should have 8-12 charts interspersed.

The intended result is dense, visually rich pages with 60-80% coverage. For the associate's draft, that means moving each graphic from the end to the spot directly beneath the paragraph it illustrates.